**Sentry connector: create and update tools**

The Sentry connector for Claude is not limited to lookups, since five of its 20 listed tools create or update things in Sentry. The three creation tools are `create_team`, `create_project` and `create_dsn`. The two update tools are `update_project` and `update_issue`. Creating projects is also one of the capabilities named in the description on the connector's Claude marketplace listing.